# A Windows habit in a server entry

Dmitri develops on Windows and wraps every `npx` call in `cmd /c`. His organization has Verified status, and he wants his plugin's npm packages pinned with a lockfile for the Claude plugin directory. His current entry also launches the server through `tsx`.

The npm lockfile form expects a specific shape. The MCP server's `command` is `npx`, and its `args` start with `-y` and the package at an exact version:

```json
{
  "mcpServers": {
    "my-server": {
      "command": "npx",
      "args": ["-y", "<package>@1.2.3"]
    }
  }
}
```

No shell such as `cmd /c` is allowed, and no other `npx` option. The entry must start the server's own package, not a script runner such as `tsx` or `zx`. This form also needs a matching `package.json` and `package-lock.json`, and it doesn't cover an LSP server.